**Where in the response do I see that Claude Haiku 5.5 declined, and whose job is the recovery?**

Look at `stop_reason`. Claude Haiku 5.5 runs safety classifiers that can decline a request, and a declined Messages API request comes back with this value:

```json
{ "stop_reason": "refusal" }
```

Recovery belongs to your code, because Claude Haiku 5.5 has no server-side fallback. Add a branch for `refusal` that decides what your application does next, for example telling the user that the request couldn't be completed. This handling is on the migration list for every starting model, so it applies to code coming from Claude Haiku 4.5 as well as from Claude Haiku 3.5 or Claude Haiku 3.